**Q: I tweaked my system prompt halfway through a running Claude Opus 5.6 conversation and the next Claude API call came back with a 400. The system prompt is just a request field, so why can't I change it whenever I like?**

Editing the system prompt mid-conversation can fail what the Claude API calls the prefix check, and that failure returns a 400 error. With Claude Opus 5.6, change the system prompt only in new conversations.

For a conversation that has already started, leave its system prompt as it was and add your new instructions in a new message. When you roll out a prompt update, this means two paths: fresh conversations get the revised system prompt, and conversations in progress get the added instructions as a new message.